**I already accepted Claude Code's trust dialog for my top-level `~/work` folder, so everything beneath it should count as trusted. Why did my resumed teammate lose its instructions over trust?**

Trust for a parent folder doesn't satisfy this check. When Claude Code brings back a stopped agent team teammate, it looks at the folder that the teammate's subagent definition file came from. If that folder has no saved trust, the definition isn't re-applied, and the teammate runs with the team-essential tools and no custom instructions.

The check covers definitions in the `.claude/agents/` directory of the project or of a directory added with `--add-dir`. The `--debug` log names the folder in question. Run `claude` in that folder and accept the trust dialog there.